The `pptx` skill in Anthropic's anthropics/skills repository makes quality checks (QA) mandatory for PowerPoint decks Claude produces, in three kinds: content QA, file QA and visual QA. The skill says the first render usually has a few real issues, naming overlaps, overflow and misalignment. Its instruction is to find and fix those problems, re-render only the slides that changed, and then stop.